Service account keys act as a service account, not as a person, which makes them the Claude Developer API key to give a shared or unattended workload that has to use a key. A teammate leaving the organization has no effect on such a key; it stops when its service account is archived. Creating one is reserved for organization admins, so a developer who needs a service account key for a workload has to ask an admin for it.